**`prevent_destroy` in the Terraform setup for customer-owned storage**

`prevent_destroy` is carried by the key, the bucket, the bucket's settings and its bucket policy when an Amazon S3 bucket is set up with Terraform for Enterprise Frontier Safeguards (EFS, in beta). As a result, `terraform destroy` without `-target` fails and destroys nothing. To remove Anthropic's access, run the removal command in the Terraform file's header, which removes only the bucket's roles and their policies.